**The local session list and the start of capture**

The Compliance API's local session list, which covers Claude Enterprise sessions on users' machines, requires at least one captured Claude API call before a session appears. A session that finished before capture started for the organization is left out. One that was already running at that point is listed, and its `created_at` is the time of its first captured call. Being listed does not mean every message is readable: some can be marked unavailable, for example when Anthropic's data-handling policies withhold their content.